**Q: Agent layout in the enterprise-devops sample from the plugin-structure skill?**

Agents are Markdown files grouped by role into two folders. This sample is the advanced example of the plugin-structure skill in the plugin-dev plugin for Claude Code, in Anthropic's anthropics/claude-plugins-official repository. `agents/orchestration/` contains deployment-orchestrator.md and rollback-manager.md. `agents/specialized/` contains kubernetes-expert.md, terraform-expert.md and security-auditor.md. The manifest at `.claude-plugin/plugin.json` points to both folders through an `agents` array:

```json
"agents": [
  "./agents/orchestration",
  "./agents/specialized"
]
```

The same sample handles its commands in a matching way, with category subdirectories listed in a `commands` array.